# Decision guide: is your Claude on Google Cloud Anthropic managed or Google managed?

Before following any setup steps for Claude on Google Cloud, work out which of two services you have. With Anthropic managed, Anthropic runs the Claude API. With Google managed, Google runs Claude models within Google Cloud's Agent Platform. The two are set up differently. Something that you already have will identify the service, and there are three places to look.

| Where to look | Anthropic managed | Google managed |
|---|---|---|
| Python SDK client in your code | `AnthropicGoogleCloud` | `AnthropicVertex` |
| Host in your request URLs | `claude.googleapis.com` | An Agent Platform host, such as `aiplatform.googleapis.com` |
| Google Cloud console | The option labeled Anthropic managed, on the Claude Platform page | Claude models, on the Model Garden page |

**If your evidence is in the Google managed column,** the Anthropic managed steps don't apply. Follow the Google managed setup instead.

**If your evidence is in the Anthropic managed column,** your service is Claude Models on Google Cloud (Anthropic managed). Gather these before starting:

- A Google Cloud project.
- The gcloud CLI, installed.
- Python 3.10 or later, needed only if you will call Claude from Python.
- Claude Code version 2.1.307 or later, needed only if you will use Claude Code.

For the last item, the first command below prints the installed Claude Code version and the second updates it.

```bash
claude --version
claude update
```